**The `runner` chain in the Agent Proxy egress rule**

The `runner` chain filters the `claude` user's outbound traffic in the example nftables egress rule for Claude Code's self-hosted Agent Proxy (public beta) on a Linux VM. The `output` chain jumps to it with `meta skuid "claude" jump runner` and accepts other users' traffic. It drops non-local source addresses, rejects DNS on port 53 and loopback SSH on port 22, accepts other loopback traffic, permits the proxy on port 8443 and `direct_api` addresses on port 443, and rejects the rest.

```text
chain runner {
  fib saddr type != local drop
  meta l4proto { tcp, udp } th dport 53 reject
  oif "lo" tcp dport 22 reject
  oif "lo" accept
  ip daddr <monitoring-range> tcp sport 8080 ct direction reply accept
  ip daddr <proxy-ip> tcp dport 8443 accept
  ip daddr @direct_api tcp dport 443 accept
  reject
}
```